**Decision Guide: Choosing How to Install rust-analyzer for the rust-analyzer-lsp Plugin**

The README of rust-analyzer-lsp, Anthropic's Rust language server plugin for Claude Code, lists four ways to install rust-analyzer. The questions below lead to one of them.

**1. Is rustup available?** If so, use it. Of the four methods, rustup (the manager for Rust toolchains and components) is the one the README labels as recommended.

```bash
rustup component add rust-analyzer
```

**2. Is the machine a Mac with Homebrew?** Homebrew is a package manager, and the README gives it as the route for macOS.

```bash
brew install rust-analyzer
```

**3. Is the machine running Linux?** The distribution's package manager can install rust-analyzer, and the command depends on the distribution. Ubuntu and Debian use `apt`, while Arch Linux uses `pacman`. Both commands are run with `sudo`.

```bash
# Ubuntu/Debian
sudo apt install rust-analyzer

# Arch Linux
sudo pacman -S rust-analyzer
```

**4. Do none of these fit?** A manual download remains. Pre-built binaries, meaning programs that have already been compiled, can be downloaded from the releases page of the rust-lang/rust-analyzer repository on GitHub: https://github.com/rust-lang/rust-analyzer/releases.

In each of the three command-line methods, the name passed to the installer is the same, `rust-analyzer`, without the `-lsp` suffix that belongs to the plugin's name.